**When only `GET` and `DELETE` are allowed on the Claude Tag API**

Some Claude Enterprise organizations can send `GET` and `DELETE` requests to the beta Claude Tag API and nothing else. That API configures and audits Claude Tag, which is Claude working as a Slack teammate. An integration that depends on a different HTTP method cannot make those calls for these organizations. The limit comes from how the organization is set up: it applies to those with a restricted compliance configuration, such as zero data retention.